Build systems with no route to the Claude Code release host can still produce a Claude apps gateway image: the organization mirrors the release into its internal registry and pins the version its fleet runs. Before the binary is copied into the build context, it gets checked and then marked executable with `chmod +x claude`. The file to check it against is the release's GPG-signed `manifest.json`.